**Q: The Verification Portal asks me to confirm that our organization doesn't process PHI. Some customer traffic does include it. What happens either way?**

An organization that processes protected health information (PHI) doesn't get Enterprise Frontier Safeguards (EFS). Confirming in the Verification Portal that an organization doesn't process PHI has its own cost: it rules out HIPAA readiness for that organization, and it is among the portal choices that are hard or impossible to reverse. Since your customers' traffic includes PHI, plan how to split that traffic out before you accept the EFS terms for offering EFS on Claude Platform.